**Translating our Linux runbook for a Windows coworker. What do the two tunnel log filters become?**

Swap `grep` for `Select-String` and keep everything else. The MCP tunnels quickstart for Claude Platform (research preview) checks its proxy and cloudflared containers like this in Windows PowerShell:

```powershell
docker compose logs mcp-proxy | Select-String "route configured"
docker compose logs cloudflared | Select-String "Registered tunnel connection"
```

Your macOS and Linux readers pipe the same two logs to `grep` with the same quoted phrases. On every system the expected output is one matching line from `mcp-proxy`, for the `echo` route, and four from `cloudflared`. An empty result right after startup means your coworker should rerun the commands.